Luis wants his tutoring app's footer to show how much effort the next turn will use. His editor autocompletes a promising field on the TypeScript Agent SDK's startup message, yet the value is `undefined` on every run, and he suspects a bug.

The behavior is intended. The `effort` field of `SDKSystemMessage`, the initialization message, holds the effort level set for the session's next turn: `"low"`, `"medium"`, `"high"`, `"xhigh"` or `"max"`. It is `null` when Claude Code sends no level, and it requires Agent SDK v0.3.234 or later. Claude Code sets the field only on the init message that it sends to Remote Control clients. It omits the field from the init message that an SDK application reads.

Luis's app is an SDK application, so upgrading the SDK will not make `message.effort` appear there, and his footer cannot take its value from this field.